**A faulty signature or a payment issue when using Claude through AWS**

Incorrect AWS credentials, or a SigV4 signature with a problem, can get a request to Claude Platform on AWS rejected. The response in that case has status 401 and type `authentication_error`. Payment trouble is a separate matter: users of this platform review their payment details in AWS Marketplace, and the error that sends them there is `billing_error`, status 402.